https://platform.claude.com/docs/en/build-with-claude/claude-on-amazon-bedrock-legacy is the Claude Platform documentation page for the Amazon Bedrock `bedrock-runtime` integration. That integration is the one that uses the InvokeModel and Converse APIs and names models with Bedrock-style IDs. Claude Haiku 4.5 is available through it, under the ID `global.anthropic.claude-haiku-4-5-20251001-v1:0`, and the model's reference links point to this address under the title "Amazon Bedrock (bedrock-runtime)".